Copying an example months ago, the developer of a meal-kit company's substitution helper ended up with `us.anthropic.claude-opus-4-6-v1` as its model ID on Amazon Bedrock. Now finance asks whether the same traffic could cost less without changing the model.

It can. The `us.` prefix selects a regional (CRIS) endpoint, which routes traffic through specific geographic regions. On Claude 4.5 and later models outside AWS GovCloud, regional endpoints are priced 10 percent above global endpoints. A global endpoint, which routes dynamically to regions with available capacity, carries no pricing premium at all.

Since the helper has no need for fixed routing, the developer changes the ID to `global.anthropic.claude-opus-4-6-v1` and keeps Claude Opus 4.6. An application with data residency or compliance requirements could not make this swap, because regional endpoints are required in that case.